**How do PHI and a BAA affect access to Claude's Enterprise Frontier Safeguards, platform by platform?**

On Claude Platform, the deciding factor is protected health information (PHI). Accepting the Enterprise Frontier Safeguards (EFS) terms grants access only to organizations that don't process PHI. A Business Associate Agreement (BAA) with Anthropic creates no exception, so an organization that processes PHI stays outside EFS with or without a BAA.

On two cloud platforms, the BAA itself is the limit: a company that has one can't currently get EFS on Amazon Bedrock or on Claude Models on Google Cloud (Google managed).

These limits matter when you plan to offer EFS to your customers, a beta feature in which safety data goes to a bucket that you or the customer holds.